One week Amara needs to research the market for data engineers, and the next week for product designers. As a consultant building agents for clients, she wants a single saved prompt that works for any role and passes the research to a specialist helper.

In Anthropic's `anthropics/claude-cookbooks` repository, the chief of staff agent's `talent-scan` command does both in the first line of its prompt body:

```
Use the recruiter subagent to perform a talent market scan for: $ARGUMENTS
```

The opening words delegate the job to the recruiter subagent, a helper agent that the command names to carry out the scan. The ending, `$ARGUMENTS`, is a placeholder that stands for the subject of the scan. No job title is written into the line, so the same file can cover data engineers or product designers.